**An outside firm handles our security around the clock. Can their address be the security contact when we apply for Enterprise Frontier Safeguards on Claude Platform?**

An address on the firm's own domain won't meet the requirement. On Claude Platform, the security contact in the Enterprise Frontier Safeguards (EFS) application has to be on your email domain.

Availability is the other condition: the contact must be reachable 24/7. That part applies wherever you use the Verification Portal application for EFS, which is in beta, including Claude Platform on AWS and Claude Models on Google Cloud (Anthropic managed). Ask your security team early who can satisfy both conditions, since the contact is one of several answers you'll need from other teams.